An indie game developer spends her days in a terminal, refactoring scripts and fixing build errors. She already chats with Claude about design ideas and has been pasting code back and forth between a browser and her shell. She assumes a command-line coding assistant would mean a second bill.

With the Claude Max plan, it doesn't. Max, the paid plan for individual consumers, includes access to Claude Code, Anthropic's tool for terminal-based coding workflows, under one unified subscription. She can subscribe to Max once and use it both for her Claude conversations and for coding with Claude Code in the terminal. Max costs $100 per month on the web and is billed monthly; mobile pricing may differ by app platform.